**Code review: structured output parsing in the Anthropic C# SDK**

A pull request upgrades a service to version 13.19.0 of the Anthropic C# SDK and leaves this code untouched:

```csharp
try
{
    var order = StructuredOutput.Parse<Order>(element); // element is a JsonElement
}
catch (InvalidOperationException)
{
    // meant to handle invalid UTF-8
}

var options = new JsonSerializerOptions { AllowDuplicateProperties = false };
```

**The catch block needs a new exception type.** Version 13.19.0 (2026-12-09) made `StructuredOutput.Parse<T>(JsonElement)` and `StructuredOutputModel.FromJsonElement<T>` stop copying the element to a string, and invalid UTF-8 began raising `JsonException` rather than `InvalidOperationException`. Nothing is thrown if `Order` has no property for the bad value, or holds it as raw JSON (`JsonElement`, `object` or extension data). In that case, reading the value as a string afterwards throws `InvalidOperationException`.

**The options object does less than it appears to.** The service uses `options` to deserialize SDK unions, which are types that hold one of several variants. Version 13.18.0 (2026-12-07) sped up unions by having them read JSON as models do. With your own `JsonSerializerOptions`, `AllowDuplicateProperties = false` stopped rejecting a repeated property name inside a union, and a custom `JsonConverter<JsonElement>` stopped being consulted for the union's value. Reads through the client were unaffected.

**Treat schemas as read-only.** From 13.19.0, the helpers `CreateJsonFormat<T>` and `CreateBetaJsonFormat<T>` inferred the schema of `T` once and returned that same read-only `Schema` on later calls, which cut the memory allocated per call.

**No action is needed for the 13.17.0 parsing change.** That release (2026-12-03) made `Parsed()` parse structured output text a single time. It also brought the `organization_url_fetch_disabled` error code and the beta analytics list of projects in the new projects experience.